**Retrieving a key config through a Google Cloud project**

Sofia is a DevOps contractor for an education company that uses Claude through Google Cloud, in the Anthropic managed setup. She has the `gcloud` tool installed and needs to view one encryption key configuration belonging to the client's organization.

On Google Cloud (Anthropic managed), Claude's Get External Key call, which returns a single CMEK external key config by ID, goes to `claude.googleapis.com`:

```bash
curl https://claude.googleapis.com/v1/projects/$ANTHROPIC_GOOGLE_CLOUD_PROJECT/locations/global/claudeOrganization/invoke/v1/organizations/external_keys/$EXTERNAL_KEY_ID \
    -H 'anthropic-version: 2026-10-21' \
    -H "Authorization: Bearer $(gcloud auth application-default print-access-token)"
```

Sofia sets `ANTHROPIC_GOOGLE_CLOUD_PROJECT` to the project and `EXTERNAL_KEY_ID` to the config's ID. The URL uses the `global` location, and the usual `/v1/organizations/external_keys/` path follows `claudeOrganization/invoke`. The bearer token comes from `gcloud auth application-default print-access-token`, which the shell runs inline when she sends the request.